One review engine came to serve two slash commands in release 2.1.186 of Claude Code, Anthropic's agentic coding tool. The engine is the one used by `/code-review medium`. The command that was switched over to it is the one for reviewing a given pull request, written `/review <pr>`.